**Q: Designing the authorization screen for MCP clients. Can I hide the redirect URI to keep it clean?**

You can't hide its hostname. For authorization servers that support Client ID Metadata Documents, the Model Context Protocol (MCP) authorization specification, version 2026-07-28, makes it a MUST to display the redirect URI hostname clearly during authorization. The requirement addresses a gap in the metadata documents: on their own, they cannot prevent someone from impersonating a `localhost` URL. While you are laying out that screen, leave room for one more element, since authorization servers SHOULD also show additional warnings when a client has only `localhost` redirect URIs. Requiring additional attestation mechanisms is a further option that the server MAY adopt.